`client.beta.organization.claude_tag.bundles.domains.update` is the Python SDK method that edits a domain entry in a Claude Tag Bundle. A domain entry allows or blocks Claude's network requests to the hosts it names, and an update changes which requests it matches. The update is partial: any field omitted from the call retains its stored value. No new ID is issued either, so the edited entry is still addressed by the `apr_` ID it had before. The method belongs to the Claude Tag API, which is in beta and available to Claude Enterprise organizations only.